**Q: I believe the Softr connector has dedicated tools for branching in automations, separate from the one that adds an ordinary node. Can you confirm?**

Confirmed. In Softr, workflows are multi-step automations with triggers, actions and branching logic, and the Softr connector gives Claude tools to build them. The workflow tools include `create_workflow`, `add_node`, `add_branch_node`, `create_branch` and `delete_node`. Two of them, `add_branch_node` and `create_branch`, refer to branching in their names and are listed separately from the general `add_node`. The remaining two, `create_workflow` and `delete_node`, are named for creating a workflow and removing a node.